A skills-only Claude plugin entry marked `strict:false` may come without a `plugin.json`, and CI does not reject it for the missing manifest. A minimal manifest is synthesized to mirror the way the marketplace loads such entries, and that is what gets validated. Entries that do include `plugin.json` go through `claude plugin validate` with the CLI's own strictness, which means extra keys cause a failure. Both paths start from a clone of the external plugin at its pinned SHA, and both belong to step 30 (cli-external) of `validate-plugins` in anthropics/claude-plugins-community.